A Head of AI at a manufacturing group has limited training hours and must decide who on her staff should watch a session about pairing Claude models. She also wants to know whether it offers evidence or only concepts. Anthropic's webinar "Building on the Claude Platform: Claude Fable 5 and model orchestration patterns" shows how the advisor pattern runs on the Claude Platform, together with eval results on intelligence and cost. In that pattern, a smaller, cheaper model does the work while Claude Fable 5 sets the strategy. The intended audience includes Heads of AI like her, as well as platform engineering and architecture leaders who own model strategy and internal evals. Developers building agents and orchestration on the API are also named, which covers her agent team.